Managed `PostToolUse` hooks in Claude Code changed in version 2.1.334. When such a hook supplies a rewrite and the tool can't use it, Claude now gets an error that says so. For the rewrite to be kept, the hook has to return the tool's own output shape. The changelog entry is specific to managed hooks of the `PostToolUse` type.